**`permissions.additionalDirectories` (Claude Code setting)**

`permissions.additionalDirectories` is a Claude Code setting that persists additional working directories across sessions. Additional working directories are extra folders where Claude can read and edit files. The command-line flag `--add-dir` also adds such folders, as in `claude --add-dir ../apps ../lib`, but it has to be supplied at each launch. Recording the folders under `permissions.additionalDirectories` in settings removes the need to repeat the flag every time you start Claude Code.